A credential's `updated_at` field (`updatedAt` in the Java and PHP SDKs, `UpdatedAt` in C# and Go) is the exception to a general rule of the Claude Tag API, a beta for Claude Enterprise organizations only. The rule is that a request altering nothing also writes nothing. The exception applies to any request that sends the secret of a Bundle credential: such a request always moves the timestamp.